**Where a tunnel deployment keeps its keys**

Three secrets can sit on the host of a Docker Compose MCP tunnel for Claude Enterprise: the connect token, the TLS key and the CA key. The CA key is absent when you supply your own server certificate. Guarding them takes file permissions, encryption at rest, and treating anyone with Docker access as having root access. An encrypted backup is also needed, refreshed after every new CA or token. All of these secrets live in the deployment's `data/` directory.